# Impact assessment: moving a nightly report job from User to Viewer

**Proposal.** A nightly job on Claude Models on Google Cloud (Anthropic managed) runs with `roles/claude.user`. The team wants to switch it to `roles/claude.viewer`. Google Cloud IAM returns HTTP 403 for any route whose permission the caller lacks, so each task was checked.

| Task | Route | Permission | Works as Viewer? |
| --- | --- | --- | --- |
| Record queue statistics | `GET /v1/environments/{environment_id}/work/stats` | `environments.get` | Yes |
| List credentials per vault | `GET /v1/vaults/{vault_id}/credentials` | `vaults.get` | Yes |
| Validate MCP OAuth credentials | `POST /v1/vaults/{vault_id}/credentials/{credential_id}/mcp_oauth_validate` | `vaults.verify` | No |
| Stop stale work items | `POST /v1/environments/{environment_id}/work/{work_id}/stop` | `environments.processWork` | No |
| Retire unused agents | `POST /v1/agents/{agent_id}/archive` | `agents.archive` | No |

**What keeps working.** Reads of `/work`, `/work/stats` and `/work/{work_id}` need only `environments.get`. The credential inventory survives too, including reads of single credentials, and secret fields are never returned in those responses.

**What breaks.** The MCP OAuth check is the single route behind `vaults.verify`, which Viewer doesn't hold. Stopping work items requires `environments.processWork`, a permission distinct from `environments.update` and limited to Admin and User. It also governs `GET /work/poll`, `POST /work/{work_id}` and the `/ack` and `/heartbeat` routes. Agent retirement has no alternative path: agents can be archived but not deleted, and `agents.archive` belongs to User and Admin.

**Recommendation.** Split the job. The two reporting tasks move to a Viewer identity, and the three remaining tasks stay on an identity with `roles/claude.user`.